**Q: Do Claude Code's managed deny lists for MCP servers and models fail closed if I break them?**

No. Failing closed means falling back to the restrictive reading, and neither `deniedMcpServers` nor `deniedModels` does that when the whole value is invalid. Claude Code drops the value with a warning. For `deniedModels`, that means no models are blocked until you fix it. For `deniedMcpServers`, the reason is that denying every server would block servers your policy never named.

A single bad entry is less serious. Claude Code strips an invalid `deniedMcpServers` entry, or a non-string `deniedModels` entry, and enforces the rest of the list. Take the warning seriously, because a dropped deny list isn't restricting anything.